A developer designing a client-messaging feature assumes he will need a long, elaborate prompt to get usable text, and he wants to know what others have needed. At the accounting firm Armanino, Product Manager Maliq Lawrence described a lighter setup in Anthropic's case study. For its document request tool, Armanino gives Claude a small prompt. What comes back, Lawrence said, is "a really nice personalized text, about three to four sentences," that delivers exactly what the firm needs from the client to fulfill the request. The short output suits the job, which is telling a client what to provide after an incorrect document was sent.